**Finding the self-hosted calls on the SDK client**

Teams that host their own environments for Claude Managed Agents (beta) will not find a top-level self-hosting entry under `client.beta`. The relevant methods, `poller`, `stats` and `stop`, are one step below environments in Python and TypeScript. A `worker(...)` factory sits beside them and returns the self-hosted worker class, `EnvironmentWorker`. The resource that groups these calls is called Environment Work, and its path is `client.beta.environments.work`.